Developers planning model upgrades in mid-April 2026 had a Sonnet deadline to note: a retirement from the Claude API set for June 15, 2026, with Claude Sonnet 4.6 as the advised replacement. Anthropic gave the notice on April 14, 2026, when it deprecated the model that requests name as `claude-sonnet-4-20250514`. That model is Claude Sonnet 4.